Nothing was flagged when the developer of a podcast-outlining assistant on Claude Opus 5.5 replayed saved chats, and he wants to close the ticket about lost reasoning.

Whether he can depends on what those chats contained. Claude Opus 5.5 has preserved thinking: the `signature` on each `thinking` block records the `system` prompt, the `tools` and the earlier messages, and the Claude API requires a match when the block is sent back. The check only acts on blocks that a request replays.

Zero breaks is the desired result on a test slice (the set of captured conversations being replayed) that replays thinking on most turns. On any other slice, the zero is a broken measurement. The extreme case is a slice that never replays a thinking block: it scores perfectly and proves nothing about his message-handling code.